When a ski resort operator uploads the season's 180 lift maintenance logs, its backend is supposed to fan the reading out to many helpers. The developer has left a stub named `launch_parallel_job()` and can't find the endpoint to put inside it.

None exists. With dynamic workflows in Claude Managed Agents (beta), the agent itself writes the workflow and decides whether to start a run, so neither the API nor the SDKs offer a call that starts one.

The developer has two places to influence that decision. The agent's system prompt says which tasks call for a run. The `user.message` describes the work and may ask for a run outright:

```text
Summarize recurring faults across these 180 maintenance logs. Use a workflow run for this.
```

The stub therefore becomes code that sends this message to a session whose agent has `workflows` enabled in a `multiagent_20261001` block.